**I take it the stock skill in MakeBox's Horoshop plugin only flags items that have already hit zero?**

It looks at more than sold-out items. The `control-stock` skill in Store Manager for Horoshop by MakeBox finds three groups of Horoshop (Хорошоп) products: those running out, those already sold out and those not selling. To do so it uses recent orders together with current stock, and it prepares a purchase list. The plugin's Claude marketplace listing gives example requests for using the skill, including "what to reorder" and the Ukrainian phrase "що закінчується".